**Bounding a resume loop**

A loop that resumes whenever another token arrives may send many requests, since one long Claude turn can pause again and again, and every served request is billed. Decide in advance how far the application will let a turn go, and check that limit before each resuming request. On reaching it, stop. Setting a client-side limit for the turn is a recommended practice for Resumable Messages, the Claude API beta enabled with the `resumption-2026-10-08` header.